**Short one:** Polyglot shop. Need a cheat sheet for the null that wipes a deployment's spend cap.

**Answer:** In Claude Managed Agents (beta), a deployment's budget is cleared with `"budget": null` in JSON. The CLI and each SDK write that null as follows:

| Tool | Null budget |
| --- | --- |
| CLI | `--budget null` |
| Python | `budget=None` |
| TypeScript | `budget: null` |
| Ruby | `budget: nil` |
| C# | `Budget = null` |
| Java | `.budget(Optional.empty())` |
| Rust | `.budget(Nullable::Null)` |
| Go | `Budget: param.NullStruct[anthropic.BetaManagedAgentsBudgetLimitParam]()` |
| PHP | `requestOptions: ['extraBodyParams' => ['budget' => null]]` |

PHP is the odd case, sending the null through `requestOptions`. A cleared deployment budget can be set again later. The same values remove a session's budget, but that removal can't be undone.